**"Not uploading this working tree" and included git config files**

Claude Code's "Not uploading this working tree" refusal stops a repository upload for a cloud session or branch ultrareview, and it reports where the offending git setting is set. That location can be a config file that your git configuration pulls in through an `include` or `includeIf` directive. Such a file can be named even when the directive's condition doesn't apply to the repository you are uploading. The action is the same in that case: apply the fix in the message's final sentence.